**Q: I'm building a wrapper that reads Claude Code's streaming JSON output. How can it find out what state the session is in?**

Turn on session state events. When the environment variable `CLAUDE_CODE_EMIT_SESSION_STATE_EVENTS` is `1`, Claude Code inserts `session_state_changed` messages into the message stream, and each one carries the session's state. This works in only two setups: through the Agent SDK, or from the CLI with all three of `--print`, `--output-format stream-json`, and `--verbose`.

```bash
export CLAUDE_CODE_EMIT_SESSION_STATE_EVENTS=1
claude --print --output-format stream-json --verbose
```

If your CLI wrapper never sees these messages, confirm that none of the three flags is missing, since the variable depends on the full combination.